# Stateless Mode in the Official MCP SDKs

A session in the Model Context Protocol (MCP) was a protocol-level container for state across calls, identified over HTTP by the `Mcp-Session-Id` header. SEP-2567, "Sessionless MCP via Explicit State Handles" (created 2026-03-11, status Final), removes sessions from the protocol. Its reference implementation was a mode that most SDKs already had.

When the proposal was written, every official MCP SDK except the PHP SDK offered a stateless mode. The mechanism is simple: the server does not generate a session ID. Each SDK exposes the switch in its own way, and the proposal cites two examples.

In the TypeScript SDK, the session ID generator is set to `undefined`:

```typescript
sessionIdGenerator: undefined
```

In the Python SDK, a keyword argument turns the mode on:

```python
stateless_http=True
```

With either setting, the server issues no session ID.

SEP-2567 changes the status of this mode. It had been something a server author could select. For a server speaking the new protocol version that the proposal introduces, it is the only option. State that must persist across calls moves to explicit handles, which are server-minted identifiers that a tool returns and the model passes into later calls. A shopping server, for example, exposes `create_basket()`, which returns a `basket_id`, and accepts that ID in `add_item(basket_id, ...)`.

SEP-2567 records the design as it was accepted, so its statement about PHP describes the SDKs at that time. The current MCP specification and its changelog hold the authoritative requirements.